`Anthropic::Client.new`, called with no arguments in the Anthropic Ruby SDK, creates a Claude API client that resolves its credentials from the environment. It can use `ANTHROPIC_API_KEY`, `ANTHROPIC_AUTH_TOKEN`, or a profile created by the CLI command `ant auth login`. This is the preferred form for local development. The `api_key:` argument is reserved for cases where one specific key must be injected.

```ruby
require "anthropic"

client = Anthropic::Client.new

# Only when a specific key must be injected
client = Anthropic::Client.new(api_key: "your-api-key")
```